Setting a change in spend beside a change in how people work is a way to understand a move to unified Claude (chat and Claude Cowork together) in Claude Enterprise. Daily spend for the same members on both sides of the move comes from usage and cost data, a beta part of the Analytics API. The chat versus sessions split comes from activity data in that same API, which the Primary Owner alone can enable. The cross-product picture is the beta Analytics chart "How agentic is their work?".